Each time Oksana wants Claude to do something different in her GitLab pipeline, she edits the prompt text in `.gitlab-ci.yml` and commits the change. She would rather pass the task in when the pipeline is triggered.

A Claude Code GitLab CI/CD job (the integration is currently in beta) has the `AI_FLOW_*` variables for this: `AI_FLOW_INPUT`, `AI_FLOW_CONTEXT` and `AI_FLOW_EVENT`. They are used when the job is invoked via web or API triggers with context payloads. The quick-setup job prints all three:

```yaml
    - echo "$AI_FLOW_INPUT for $AI_FLOW_CONTEXT on $AI_FLOW_EVENT"
```

It then builds the prompt from the first one, with a default task as the fallback:

```text
-p "Task: ${AI_FLOW_INPUT:-'Review this MR and implement the requested changes'}"
```

Oksana can send `AI_FLOW_INPUT` with the trigger and leave the YAML unchanged.